**Incident review: resumed conversations failed after a deploy on Claude Fable 5.2**

*What happened.* A support assistant on the Claude API began returning 400 errors on conversations that customers reopened after a deploy. New conversations worked.

*Background.* On models with preserved thinking, each `thinking` block carries a signature recording the `system` prompt, the `tools` and the messages that came before it, and the API checks that record when the block is sent back. Claude Fable 5.2 enforces the check for every account and has no record-only mode, as do Claude Mythos 5.2 and the 5.6 models. Claude Mythos 5.1 enforces it by default, and a model without preserved thinking never runs it.

*Cause.* The resume path loaded each conversation from the database and rendered `system` again from the current template and a product-notes file. The deploy had changed both, so the earlier thinking blocks no longer matched.

*Why the audit missed it.* The team had read only the request builder. Persistence and resume code, process restarts and deploys all belong in a preserved-thinking migration, because each can change `system`, `tools` or `messages` between two requests of one conversation. So do compaction or truncation, reminder or context injection, media handling, plugin or MCP connection, sub-agent transcripts and model switching, which we have now queued for review.

*Actions.*

1. Store the system prompt as first sent and replay it on resume. This changes how history is carried and leaves what Claude is told alone, so it shipped immediately.
2. Consider moving the product notes out of `system`. This changes what Claude is told or trusts, one of three kinds of fix that need an eval. The others are replacing a compaction scheme and choosing to drop thinking at a boundary. A safety fix never waits for that eval.